`codeSessionRetentionIncludeSshAndWsl` extends automatic deletion of idle Code sessions in Claude Desktop on third-party (3P) to sessions on an SSH host or in WSL. Unless it is `true`, those sessions aren't affected. With the key on, every file on the SSH host or inside the WSL distribution still stays, including worktrees and Claude Code's own transcripts. The key requires version 18.19841.0 or later. Update devices before adding it, because a version that doesn't recognize it can turn off other settings.